Kwame, a DevOps engineer, pointed the company's Claude settings at a branch of the brand repository, hoping every merge would reach staff automatically. The brand never showed up. In Claude Desktop on third-party (3P), organization design systems (brand folders shared as plugins) need the marketplace entry's `ref` to be a full 40-character commit. A branch or a tag doesn't qualify.

```json
{
  "source": "github",
  "repo": "acme/brands",
  "ref": "3f9c1a7be04d52816f0c9d3e8a7b64125de0f983",
  "credentialKind": "userGit"
}
```

In the Enterprise Admin Console, the commit goes in the **Ref** field. The word `unpinned` next to the plugin's name in `main.log` points to this problem for a Git marketplace. To ship later brand changes, Kwame publishes a new version and changes the commit in the settings.